**Q: A colleague told me that the list-all calls for Jira priorities and resolutions are deprecated. Is that true? And where do I look up issue types, statuses and labels?**

Your colleague is right. The jira-api skill in Anthropic's claude-tag-plugins repository marks both list-all endpoints as deprecated and gives paged replacements in the Jira Cloud REST API: `GET /rest/api/3/priority/search` and `GET /rest/api/3/resolution/search`.

The other lookups each have their own endpoint:

- `GET /rest/api/3/issuetype` returns all issue types.
- `GET /rest/api/3/status` returns all statuses, and `/rest/api/3/status/{idOrName}` returns one.
- `GET /rest/api/3/statuscategory` returns the `To Do` / `In Progress` / `Done` rollups.
- `GET /rest/api/3/label` returns all labels and is paged.